**Q:** A teammate told me that if a Zoom RTMS stream stops with reason 8, we have to delete assets. Is that true?

**A:** Your teammate is right. In the `RTMS_STOP_REASON` enum, which says why a stream stopped, value 8 is `STOP_BC_STREAM_REVOKED`. The RTMS data types reference in the Zoom plugin's `rtms` skill (anthropics/knowledge-work-plugins) describes it as "Stream revoked (delete assets!)", so a revoked stream carries a warning that assets must be deleted. It is the only entry in that table with such a warning. Its neighbor, 7 `STOP_BC_STREAM_CANCELED`, is described only as "Stream canceled", so stop handling should tell 7 and 8 apart.